A construction software vendor automates bringing Claude into a Slack channel for each new project. For some projects the setup call returns `404`, although the developer copied the channel details carefully.

The call is the Set Up Slack Channel request of the Claude Tag API, a beta available only to Claude Enterprise organizations. Before doing anything else, that request confirms four conditions, and the developer should verify each one in Slack:

1. The channel belongs to the workspace.
2. The channel has not been archived.
3. Claude's Slack app can see the channel.
4. The app is installed for the workspace.

The last condition changes under Enterprise Grid. When the organization owns the workspace through a Grid, the app has to be installed on the Grid itself. For a setup `404` with no error code, these checks come before other diagnosis.